**Hi! My app was streaming a long essay, the turn stopped mid-paragraph, and I've got no resumption token. If I send a follow-up message, will Claude see that half paragraph?**

Not by default. With the Resumable Messages beta on the Claude API (header `resumption-2026-10-08`), the incomplete block is invisible to Claude on any supported model, such as `claude-sonnet-5-6`, unless you copy its text yourself. Put that text in a `text` block at the end of the `assistant` message.

The order of work is to prepare the turn first and then send your `user` message after the complete blocks. Preparing also covers tool blocks: add the needed `tool_result` blocks, and remove server or MCP tool calls that have no result and aren't skipped, plus `connector_text` blocks with no tool call or `fallback` block after them.